**Q: Odd outcome: my fastest Claude API configuration within the cost limit is also the fastest one at today's cost. What do I put in the side-by-side comparison?**

Say that a single configuration fills both slots. The comparison normally sets the best result at no more than today's cost beside the best result within the cost limit, and one configuration can be both. When that happens, the report states it.

Two other things belong there. If a latency target was set, mark each result as meeting it or not. Then recommend a configuration and name what would change that choice, so that the person who owns the decision can weigh it. Don't make an extra billed run just to fill in the report.